**Choosing how long an organization's Claude data is retained**

An organization that wants to define its own timeline for retaining its Claude data can do so as a customer of the Claude Enterprise plan. Team and Enterprise users alike can delete chats from the history they see in the product, while the organization-level control offered to Enterprise plan customers is the ability to set custom retention timelines.